An IT administrator at a logistics firm on the Claude Team plan gets a ticket: a dispatcher asked Claude for a flowchart and can't get it to open in a window beside the chat.

The dispatcher wants an artifact, a piece of work such as a flowchart or document that Claude opens next to the conversation. The plan is not the obstacle. Artifacts can be created in a chat on Free, Pro, Max, Ultra, Team, and Enterprise plans, and in Claude Code on every plan that includes Claude Code.

The administrator should check a required setting. Artifacts need Cloud code execution and file creation to be turned on; the updated Settings layout calls it Create and edit files. On Team and Enterprise plans it is in Organization settings > Capabilities. Someone on Free, Pro, Max, or Ultra finds it in Settings > Capabilities instead.